**Limited to billing customers: two options that disappear**

*Limited to billing customers* is a limit that Anthropic places on some organizations using Linked billing (beta), the Claude Platform OAuth feature that bills Claude API requests to a customer's organization. It removes the option of paying for a model request yourself, so a refused request can't be resent at your own expense. It also removes anything that can't bill a customer, including Message Batches and Claude Managed Agents. Take questions about the limit to Anthropic support, or to your Anthropic account team if you have one.